**MCP Inspector**

The MCP Inspector is a testing tool for MCP servers, made by the maintainers of MCP. An MCP server offers tools that Claude can call, such as `find_available_rooms` and `book_room` on a server for booking meeting rooms. Developers run the Inspector on their own computers, either in a web browser or on the command line, and use it to check whether those tools work. Testing this way lets a team find a broken tool before a staff member does.